**I added an extra query param for my own tracing, thinking it'd be ignored, and the Access Transparency log started answering 400. Related?**

Very likely. The transparency log endpoints (in beta, on the Compliance API) reject an unknown query parameter with `400`, and they do the same when one of the endpoint's own parameters is invalid. If removing yours doesn't help, the remaining causes of `400` are:

- `anthropic-version` is empty or names a version that isn't available.
- `organization_id` is malformed, or it's missing while you use a parent-organization key.
- The Compliance API isn't enabled.
- Your key covers the whole parent organization, and the Compliance API is enabled for your organization but not for the parent.